Claude usage through Amazon Bedrock is non-refundable. One group of customers has a further contact on the matter: those who hold a private offer and a direct contract with Anthropic for their Bedrock usage. Customers in that group can reach out to their Anthropic relationship manager for additional assistance. The route depends on having both the private offer and the direct contract.